**Traditional UBE and NextGen multiple choice, compared in bar-prep-questions**

In Anthropic's claude-for-legal repository, the law-student plugin's bar-prep-questions skill has an MBE mode for multiple-choice practice. What that mode produces depends on which bar exam the student is sitting. According to the skill, the traditional UBE uses the MBE (Multistate Bar Examination) for its multiple-choice portion, while the NextGen Bar Exam replaces the MBE with question sets of its own.

| | Traditional UBE | NextGen Bar Exam |
|---|---|---|
| Exam component | The MBE | Integrated multiple-choice and short-answer question sets |
| What Claude is told to generate | Classic MBE questions | NextGen-style questions, with a statement to the student that it is doing so |
| Shape of a question | A fact pattern, a call of the question, and four answer choices, one of them correct | Integrated foundational concepts across subjects, with some shorter scenarios that take selected-response answers |

Two further instructions apply to a NextGen student. The subject universe is the student's subject outline as listed by the NCBE, whose site is https://www.ncbex.org/. For format, Claude refers the student to the released NextGen sample questions on the NCBE site as the current authoritative version, and it mimics their structure.

Difficulty in MBE mode is set at bar level. The skill contrasts this with law school issue-spotter difficulty, which it describes as higher, and explains that bar questions are about knowing the black-letter rule and applying it cleanly.